For a hackathon starter kit, a developer hard-coded three prompts (install, write, run) and copied files between them by hand. The Claude API's bash tool, `bash_20250124`, which current models such as `claude-opus-5-6` accept, replaces that scaffolding because Claude can chain commands across tool calls. Given one request to install the requests library, create a Python script that fetches a joke from an API and run it, Claude's calls in Anthropic's example arrive in this order:

1. `pip install requests`
2. a heredoc beginning `cat > fetch_joke.py << 'EOF'`, which writes the script's text into the file
3. `python fetch_joke.py`

The kit's code runs each command and returns its output. Nothing has to be copied between steps: the application keeps a single bash session alive, so the file written by the second call is still there for the third.